A quote has to state which revision of a part it is priced to. That is impossible when the drawing or part carries no revision, and the revision being quoted is at risk when the customer mentions a change still pending. For these reasons both situations are always recorded as missing information and turned into questions for the customer, and the pending change is cited to the customer's own wording. The rule belongs to the customer-inquiry-intake skill of Anthropic's Claude for Manufacturing plugin.